Suppose a cleanup script for the Claude API's Dreams API, a research preview, sends an archive request for the same dream twice. The repeat changes nothing: the response is the already archived dream, exactly as it was. Dreams here are the asynchronous jobs that reorganize a memory store, and archiving is what removes them from the default list. This handling of repeated requests belongs to Archive a Dream, reached at `POST /v1/dreams/{dream_id}/archive`.